# Design note: one thinking layer for several Claude models

**Problem.** Our service sends Claude Messages API requests to several models and should let each one think. The `thinking.type` field has four possible values (`"adaptive"`, `"disabled"`, `"between_tools"` and `"enabled"`), and support differs by model.

**Rejected: omit the field everywhere.** That works for Claude Fable 5.2, Fable 5.1, Fable 5, Mythos 5.2, Mythos 5.1, Mythos 5, Opus 5.6, Opus 5.5, Sonnet 5.6 and Sonnet 5.5, which fall back to adaptive thinking, meaning Claude determines whether and how much to think. On Claude Opus 4.8, Opus 4.7, Opus 4.6, Sonnet 4.6, Opus 4.5 and Haiku 4.5, a missing field leaves thinking off.

**Rejected: send `"enabled"` everywhere.** This is extended thinking against a token budget. The ten default-adaptive models named above return a 400 error for it (and for `"disabled"`), and Opus 4.8 and Opus 4.7 reject it too. Opus 4.6 and Sonnet 4.6 accept it only as deprecated.

**Chosen: send `{"type": "adaptive"}` wherever it is supported.** It turns thinking on for Opus 4.8, Opus 4.7, Opus 4.6 and Sonnet 4.6, which also accept `"disabled"`. On models that think by default, it is identical to omitting the field, for caching as well as behavior.

**Exception.** Claude Opus 4.5 and Claude Haiku 4.5 return a 400 error for `"adaptive"`. They accept `"disabled"`, and they think only through `"enabled"` with `budget_tokens`.

**Detection.** The layer reads `capabilities.thinking.types` from the Models API and evaluates every key independently. It still handles 400 errors, because another setting, such as the effort level, can cause a supported type to be rejected.